**Which Claude Code version is inside the extension?**

An IT support technician named Hana gets a ticket from an engineer who can't find a Claude Code command in VS Code. The command has a minimum version, and Hana needs to know which version of Claude Code the engineer is running in the editor. She wonders whether she needs a chart that maps extension releases to Claude Code releases.

No mapping is needed. The Claude Code VS Code extension bundles Claude Code, and the extension's version number matches the version of Claude Code it bundles. Reading the extension's version tells Hana the bundled Claude Code version directly.

If that number is lower than the minimum version for the feature or command, the engineer should update the extension in VS Code's Extensions view.